**Collecting the answer text from an SDK-driven Claude agent in Python**

When an application cares only about what Claude says after the tool work is over, it needs a call that runs to completion and hands back the last message. The reply is then read by keeping the `content` blocks whose `type` equals `"text"`. In the Anthropic Python SDK, that call is the beta tool runner followed by `.until_done()`; look for it on `client.beta.messages` rather than on `client.messages`. Here `list_calendar_events` is a `@beta_tool` function.

```python
final_message = client.beta.messages.tool_runner(
    model="claude-opus-5-6",
    max_tokens=1024,
    tools=[list_calendar_events],
    messages=[{"role": "user", "content": "List my events on 2026-03-30."}],
).until_done()

answer = [block.text for block in final_message.content if block.type == "text"]
```